# From in-house agent to design system agent: Bolt's sequence of events

Anthropic's case study of Bolt, StackBlitz's tool for building applications in natural language, describes how the product's agent developed. The stages are given here in order.

**Stage 1: an internal agent.** StackBlitz first powered Bolt with an agent of its own making.

**Stage 2: plans for a v2.** The team prepared a major overhaul of that agent, which Founding Engineer Dominic Elm described as "a ton of improvements."

**Stage 3: the Claude Agent SDK arrives.** The SDK, a toolkit for building agents on top of Claude Code, appeared during that planning. Elm said it made sense to adopt something that so many people already used. For a small AI team, the choice meant attention could shift to product innovation and away from building and maintaining agent infrastructure.

**Stage 4: full commitment.** StackBlitz became one of the earliest teams to go all in on the SDK. Long use showed Elm how flexible it is, and he said that its shape "just allows you to build almost any workflow."

**Stage 5: the design system agent.** One such workflow is Bolt's design system agent. It reads a company's documentation files, Figma tokens, npm packages, GitHub repositories and Storybook sites. Across them it settles conflicts, maps design tokens and sorts out component variants, ending with a consolidated intermediate representation of the full design system. Parallel tasks go to custom sub-agents in the SDK. According to Elm, parallelizing improves overall speed, and the sub-agents' work stays out of the main agent's context window.